**Worked example: a rubric changes partway through a `/claude-api hillclimb` run**

A team is using `/claude-api hillclimb`, the workflow that iteratively improves a Claude-powered app against a fixed eval. Their app answers product questions, and they split the eval cases into train (read while iterating) and test (used for scoring). They verified the grader before round one.

Several rounds in, the failures about billing questions have not shrunk. The team has added billing content three rounds in a row, and each addition reads as correct. Nothing in the score history looks suspicious, because there has been no sudden leap. That quiet pattern is how mid-run grader drift presents itself: a stale canonical answer, or a rubric slightly off for one feature, leaves that feature stuck regardless of the content supplied, even on an eval that passed its initial trust check.

Three resisted rounds is the threshold, so they open the billing rubric instead of drafting a fourth attempt. The canonical answer turns out to be out of date, and they correct it.

Fixing the rubric creates three obligations:

1. Re-grade everything, not only the billing cases in the latest variant.
2. Quantify how far the grades shifted between the old rubric and the new one.
3. Decide, together with the user who owns the app, whether the rounds already run still stand.

In this case the team concludes that the earlier rounds hold and continues the loop. When it ends, they set the codebase to the version that won on test and headline the test-score delta between baseline and winner. Both numbers already exist from the per-round runs.